# Worked example: renaming a memory into an overlapping path

Suppose a Claude Managed Agents memory store holds two memories, one at `/notes` and one at `/todo.md`. A developer using the beta Memories API wants to move the second to `/notes/todo.md`, and sends an update that changes its `path` and includes a `content_sha256` precondition, which ties the update to a hash of the memory's content.

**What the precondition checks.** A precondition asserts the current state of the memory being updated. Even though this update changes `path`, the hash is still compared with the current content of the memory at `/todo.md`. The destination path plays no part in that check.

**Why the rename fails.** Two paths overlap when one is an ancestor of the other, and `/notes` is an ancestor of `/notes/todo.md`. Creating or renaming a memory at a path that another memory uses, or at one that overlaps another memory's path, returns HTTP status 409 with a path conflict error object:

```json
{
  "type": "memory_path_conflict_error",
  "conflicting_memory_id": "mem_...",
  "conflicting_path": "/notes"
}
```

**Freeing the path.** The field `conflicting_memory_id` gives the ID of the memory that blocked the write, here the one at `/notes`. The developer renames or deletes that memory and then retries the move. Someone who was creating a memory, and really meant to change the blocking one, would update that memory instead.

**If the ID is blank.** When the blocking memory can't be identified, `conflicting_memory_id` is an empty string. The step in that case is to retry the request.